Leadership responds to a cost figure more than to a tally of headcount mismatches (breaks), so when reconciling headcount in Claude Cowork, ask for cost impact: "Show the loaded-cost impact of each break." If the goal is to chase just the items that changed since the previous reconciliation, ask what changed by including "compare to last month's recon and highlight new breaks."